**My Zoom Windows app worked earlier this week and now returns `AUTHRET_JWTTOKENWRONG`. That only means a malformed token, doesn't it? Expiry can't be the reason.**

Expiry can be the reason. The Windows authentication guide in the Zoom plugin (partner-built, in Anthropic's knowledge-work-plugins repository) lists four causes of `AUTHRET_JWTTOKENWRONG`, which is code 3. The JWT (JSON Web Token) may have expired, typically after 24-48 hours. It may have been generated with the wrong SDK Key or Secret, generated for a different app, or be malformed. The guide's fixes are to generate a fresh JWT from the Zoom Marketplace, to verify that the SDK credentials match, and to check the format: the token starts with "eyJ" and has two dots.